**Q: So Claude wrote out a link in its own reply, I said "great, open that," and web fetch wouldn't. Bug?**

That is intended. Claude's web fetch tool cannot fetch a URL that appears only in Claude's own output, a rule designed to limit data exfiltration. A URL qualifies only if it has already appeared in the conversation in one of these places:

* a user message
* a client-side tool result
* an earlier web search or web fetch result

Your follow-up referred to the link without containing it. If you trust the address, paste it into your message so that it appears in a user message. Keep in mind that the rule lowers exfiltration risk but leaves residual risk, so use the tool only in trusted environments or with non-sensitive data.